**Code execution calls mixed with client tool calls**

The code execution tool normally runs on Anthropic's side, but its result is deferred in one case. If Claude calls one of the application's client tools alongside code execution, the Claude API response contains the code execution call and omits its result. The application runs its own tools and sends back their `tool_result` blocks, the blocks that return client tool output. The code execution result then appears in a later response.